# Worked example: adding up Compliance API traffic for two account layouts

**Layout A: a parent organization with two linked organizations.** Three jobs call the Compliance API (`/v1/compliance/*`), each with its own key.

| Job | Key | Requests per minute |
| --- | --- | --- |
| Activity Feed reader | Compliance Access Key | 300 |
| Reader for linked organization 1 | Its Admin API key | 200 |
| Reader for linked organization 2 | Its Admin API key | 200 |

No job reaches 600 alone, but the total is 700. The limit of 600 requests per minute is held by the parent organization, and Compliance Access Keys, the Admin API keys of every linked organization, and every Compliance API endpoint draw from that one pool. The jobs must shed 100 requests per minute between them. A fourth key or a different endpoint adds no capacity; a higher limit has to be requested from the Anthropic representative.

**Layout B: a standalone Claude Console organization.** It has no parent, so the 600-request budget attaches to the organization itself. Two Admin API keys sending 250 requests per minute each use 500 together and leave 100.

**What the sum misses.** Staying under 600 does not rule out a 429 Too Many Requests, because some calls face a further limit:

- The remote (cloud) session endpoints have a second request budget.
- The remote session list has a lower limit when `order_by=updated_at` is set.
- Security posture has its own lower limit.
- A project or file delete in the new projects experience can exhaust a separate delete budget.

One more 429 has nothing to do with counting. On a very large session, the local session messages endpoint, which serves sessions run on users' machines, might answer "Server busy reading large transcripts". That is not a rate limit and not a limit on your organization.